Developers keep messaging Darnell screenshots of failed sessions that end in a wall of shell trace output. His clone script still has debugging switched on and never says plainly what went wrong.

That script is the `checkout` lifecycle hook on a Claude Code self-hosted environment runner (public beta on Team and Enterprise plans). For a repository the session pushes results to, the runner fails the session when the hook exits 0 without leaving a usable checkout, or exits non-zero with any status other than `108`, the code for deliberately refusing a session. On a non-zero exit, the user sees the tail of the script's stderr.

Darnell should remove `set -x` before deploying, never print secrets to stderr, and write the reason as one short line, last, just before exiting non-zero:

```bash
echo "Git mirror is unreachable" >&2
exit 1
```